**Q: What's `hooks/.ccr-launcher/` in my session's config directory? Can I put my own scripts in it?**

A: It's a reserved subdirectory where a Claude Code self-hosted runner (v2.1.229 or later) writes hook scripts supplied by Anthropic's control plane. The runner registers those scripts in a separate settings file that it passes to the session with `--settings`, so the seeded `settings.json` and your own scripts at `hooks/<name>` remain untouched.

Keep your scripts out of it. The runner recreates the subdirectory for each session, and it doesn't seed host content at `~/.claude/hooks/.ccr-launcher/` into sessions. Your hooks belong at `hooks/<name>`. Self-hosted environments are in public beta on Team and Enterprise plans.